"Signed in as a different account" and "Access blocked" are two messages that can interrupt setup of Claude Models on Google Cloud (Anthropic managed), the Claude API run by Anthropic. The first shows up after following the setup link. Click **Log out and continue**, then use the contact email address that you entered during organization setup. The second appears on a Google page, and clearing it takes a Google Workspace or Cloud Identity administrator, who has to allow the Claude Console in Google Workspace.